**Q: Two of us ran the same async tools program against Claude Managed Agents and compared screens. The text doesn't match, and the messages aren't even in the same sequence. Did one of us misconfigure something?**

Probably neither of you did. The Python tutorial program has a `claude-opus-5-6` agent call a custom `deploy` tool, runs that tool on a background thread, and asks for a release note while it runs. Both the wording of the agent's messages and their order differ from run to run, so mismatched screens are expected.

Compare the endings instead. A normal run closes with `Session idle: end_turn`, meaning the turn is over. The messages above that line usually include the draft and the deploy's outcome, however they're phrased or arranged. Async tools are part of the Managed Agents beta (`managed-agents-2026-04-01`).